**Does Claude Code's own traffic to the model go through the network sandbox in Claude Desktop Code sessions? What about the iOS Simulator?**

Claude Code's own connections bypass it. Its inference, telemetry, and plugin update connections all run outside the sandbox that Claude Desktop applies to shell commands. A shell command or HTTP hook calling your inference provider is a different matter and does need that host in `allowedEgressHosts`.

Two more things move outside the sandbox depending on what you enable. With the iOS Simulator turned on, Claude's simulator tools run outside it. And if you allow Code Mode in a setup where you require the sandbox, the scripts Claude runs are outside it as well.